Automating a task, pulling in data from an outside service, or fitting Claude into a workflow that already exists can all be done from inside an ordinary Claude conversation. What makes these possible is a set of connected tools hosted on the internet. Those tools come from a remote Model Context Protocol (MCP) server, and they are available after the user adds that server to Claude through a Custom Connector and completes any authentication that it requires.